**Questions and answers on MCP elicitation forms**

Elicitation is the MCP (Model Context Protocol) mechanism by which a server asks the user for structured input during a tool call. These answers follow the elicitation reference in the `build-mcp-server` skill of Anthropic's `mcp-server-dev` plugin.

**What can a form contain?**
The schema is a flat object of primitives: `string`, `number`, `integer`, `boolean` and `enum`. Nesting and arrays of objects are not allowed. These limits are deliberate and keep forms simple.

**Which string formats are available?**
There are four: `email`, `uri`, `date` and `date-time`.

**How do fields get their labels?**
Set `title` and `description` on each property, and they become the form labels.

**What can come back to the server?**
The response has one of three actions. With `accept`, the user submitted the form, and `content` is present and validated against the schema. With `decline`, the user explicitly said no. With `cancel`, the user dismissed the form by escape or by clicking away. The last two carry no `content`.

**If neither has content, can `decline` and `cancel` share one code path?**
The skill advises separating them when the difference matters. A person who declines meant to refuse, whereas a person who cancels may have done so by accident.

**Which hosts will show the form?**
Support is described as very recent. Claude Code has had it since v2.1.76, covering both `form` and `url` modes. For Claude Desktop the status is unconfirmed, with the skill's note reading "likely not yet or very recent". For claude.ai the status is unknown.